Twice in one month, a consultant named Gareth added the same backup folder in Claude Desktop on third-party (3P). Now one session appears two times, and beside his Northwind project sits another called **Northwind (1)**.

This is how the **Import from Claude** wizard treats a folder added again in step 2. It skips the sessions it marks as already imported and copies the others. A session that changed after the first import counts differently: it is copied once more, as a separate session. A project can also arrive a second time, with a number after its name, which explains **Northwind (1)**. The skipping depends on the app version. On Claude Desktop versions before 3.1623.0, the wizard copies every session again when the same folder is added.